**Per-thread event streams versus the primary thread**

A session thread's event stream, served at `/v1/sessions/{session_id}/threads/{thread_id}/stream`, exposes the activity of one agent in a Claude Managed Agents (beta) multiagent session. Every session thread has one. It complements the primary thread, the session-level stream to which critical events are proxied and which holds only a condensed view. Use the per-thread stream, or list the thread's events, to investigate a particular agent's reasoning and the tool calls it made.